**Decision guide: may this inquiry be quoted?**

The quote-build skill in Anthropic's Claude for Manufacturing plugin has Claude read several status fields on the intake form, the record of a customer inquiry, before pricing. Each field answers a different question.

**Has the estimator ruled on the bid?** The answer comes from `bid_decision_state` and each line's `line_bid_decision`, never from context.
- `declined` blocks the inquiry, or that line, which is listed as not quoted by the estimator's decision. Reopening it is a new decision.
- `draft`, or a set `bid_decision_reset`, means that no ruling covers it. Claude quotes only if told to in the run, and the quote records that it proceeded on an unconfirmed recommendation.

**What was recommended?** A `recommendation` of `no_bid` is a recommendation and not a decision. Claude goes ahead only on the estimator's word and says so in the quote's assumptions.

**Was the scoring complete?** When `recommendation_provisional` is true, answers were still outstanding at scoring time. Claude quotes if the estimator says to and puts those open questions on the assumptions list, since the price rests on them.

**Can the plant build it?** When `hard_disqualifier_stopped` is true, the plant cannot build the job as specified. Only an explicit override allows a quote, and the disqualifying constraint appears on the exclusions list.

**Is the inquiry current?** `inquiry_state` is a separate axis, and the skill names reading it as a decision as the error to avoid.
- `superseded` blocks, because a later revision exists and is the one to quote.
- `stale` does not block and never means declined. The customer went quiet on open questions, so Claude either quotes with exclusions naming them or does not quote. Silence is never taken as a no.